# How to keep a long Claude Code cloud session within its context window

These steps apply to a Claude Code session running on cloud infrastructure. The three commands in steps 2, 4, and 5 are described for cloud sessions outside a project's threads.

**1. Check which model the session uses.** On some models a cloud session can hit the context limit before it compacts, that is, before it summarizes the conversation to free space:

- Claude Haiku 4.5, Claude Sonnet 4.5, Claude Opus 4.5, and earlier models
- Sonnet 4.6 and Opus 4.6 with extended context

With any other model, the session compacts on its own before the conversation fills the auto-compact window.

**2. Inspect the window.** Run `/context` to see what is currently in it.

**3. Move side work elsewhere.** Claude can use the Agent tool to spawn subagents, which handle research or parallel work in a separate context window so the main conversation stays lighter. Definitions in the repository's `.claude/agents/` directory load automatically. In a project, whether a repository's subagents load depends on the thread, so check that first.

**4. Compact by hand.** `/compact` summarizes the conversation, and you can tell it what to focus on:

```
/compact keep the test output
```

**5. Start over when the history no longer helps.** `/clear` gives you a new conversation with empty context inside the same cloud session.

**6. Make compaction happen sooner.** On any model, a smaller auto-compact window triggers compaction earlier. Add `CLAUDE_CODE_AUTO_COMPACT_WINDOW` to the environment variables of the cloud environment the session runs in, with a value such as `150000`:

```
CLAUDE_CODE_AUTO_COMPACT_WINDOW=150000
```